**Halfway through the Enterprise Frontier Safeguards form and nothing is saved yet. How do I check the Compliance API without losing my place?**

Open a second browser tab, go to the Claude Console's Compliance page at `platform.claude.com/data-controls/compliance`, and look at the **Compliance API** toggle. Keep the first tab on the Data retention page, because setup for Enterprise Frontier Safeguards (EFS, in beta) on Claude Platform on AWS has you stay there until the single save at the end.

The check matters for Transcripts, the records Anthropic sends to your bucket for your team to read. A request sent while the Compliance API is off might have no Transcript, and turning the API on afterward doesn't guarantee one. Confirm it's on before any request goes out, and leave it on.